**We'd like Claude Tag to reach one of our services with an API key. How do we add it, and does the key get tied to whoever enters it?**

Add the service as a connector. In Claude Tag, a connector is a service that Claude reaches with a credential of its own. An Owner or a Claude Tag admin (a custom-role permission on the Enterprise plan) adds it on the **Claude's connectors** tab under **Claude's access**.

Each connector holds one or more credentials, such as an API key for the service. Those credentials aren't tied to the person who entered them or to any other user. They belong to the agent identity, the set of service accounts that Claude acts with.